**One client, several Opus models: what to do with the header**

Consider code that sends fast mode requests to Claude Opus 5.5, Claude Opus 5 and Claude Opus 4.8 through a shared helper. Leaving the beta header in place suits all three. Opus 5 and Opus 4.8 stayed in research preview and still need it. Opus 5.5 stopped requiring it on October 15, 2026, but accepts it. That day Opus 5.5 also dropped the access request and gained a default fast mode rate limit in the Start, Build, and Scale usage tiers. The header in question is `fast-mode-2026-02-01`.